Rerunning the easy tickets that an earlier model already handled tells you little about how far Claude Fable 5 can go, since trials limited to simpler work tend to undersell its range. A more informative first trial is a job you would not have trusted to a prior model, such as end-to-end work that takes a person days. Let Claude Fable 5 scope it, ask clarifying questions, and complete it. Anthropic phrases the recommendation as starting at the top of your difficulty range.